**`fallbacks` with named models: the trade-off**

`fallbacks` can hold a list of models given by name, and doing so has one benefit and one cost. The benefit follows from how server-side fallback (the Claude API beta for retrying refused requests) bills: each attempt is priced by the model that ran it, so the list reveals beforehand which prices can apply. The cost is upkeep, because the developer who wrote the list is the one who has to keep it current.